**How to set up a weekly leave check with `/employment-legal:leave-tracker`**

These steps apply to the `leave-tracker` skill of the Employment Counsel plugin (`employment-legal`), published in Anthropic's GitHub repository anthropics/claude-for-legal. The skill looks at all open employee leaves with hard legal deadlines and surfaces only the ones on which someone must decide or act.

**Step 1. Make sure leave data is available.** The skill works from either a connected HRIS (human resources information system) or a leave register file. The register's location is:

```
~/.claude/plugins/config/claude-for-legal/employment-legal/leave-register.yaml
```

**Step 2. Supply the data if neither exists.** When no HRIS is connected and that file is absent, the skill instructs Claude to prompt the attorney to do one of two things: upload a leave spreadsheet, or add entries with the plugin's `/employment-legal:log-leave` command.

**Step 3. Run the command.** It takes no arguments, so the full invocation is one line:

```
/employment-legal:leave-tracker
```

**Step 4. Arrange the repetition yourself.** The recommended rhythm is weekly, and the skill suggests setting a Monday-morning reminder to invoke the command. Claude Code agents do not self-schedule, so running the check once does not cause it to recur. Automated scheduling requires a separate integration, such as a calendar reminder or a cron job.

**Step 5. Review the output.** Every output of the Employment Counsel plugin is a draft for attorney review, so the attorney verifies what the check surfaces and makes the decision.